**Predict the outcome: four what-ifs for a task budget in progress**

An agent on `claude-mythos-5-1` is documenting a large API through the Claude API, with the task budgets beta enabled. Its task budget is a token allowance for the current agentic turn, and the model sees it as a countdown. Predict each result before reading the answer.

**What if the client returns a `tool_result` block?** The turn continues under the same budget. Tool calls belong to the turn that issued them, so resolving them refreshes nothing. Placing a `text` block beside the result, such as `{ "type": "text", "text": "Also check the Dockerfile." }`, leaves the outcome unchanged.

**What if server-side compaction summarizes the conversation partway through the turn?** The budget is not reset, and tokens the turn already consumed still count against it. Tokens from before the turn are left out, even when a compaction at the turn's start summarizes them. Today that exclusion applies only to the budget carried across a server-side compaction. History from earlier turns still counts while it remains in the context.

**What if the client searches the response for the countdown?** It finds nothing, because only the model can see it. There is no remaining-budget field, `usage` carries no `task_budget` data, and the SDK exposes no accessor. A client can sum token usage across its loop's requests, or pass its own figure forward with `remaining` when carrying a budget across compaction.

**What if the client shrinks `remaining` on every request and also resends all history?** The model receives a budget that is too low, the countdown falls faster than it should, and `claude-mythos-5-1` finishes early. Among the fields `type`, `total` and `remaining`, the last is optional. It carries over a remainder from a prior request and defaults to `total` if omitted.